# Troubleshooting: a session keeps running after its host left the Claude Desktop allowlist

**Expected behavior.** When a device applies an `sshHostAllowlist` (Claude Desktop's list of hosts allowed for SSH remote sessions) that drops a host, new sessions and connections to it are refused. Running sessions and terminals there end within minutes, unsent messages are lost, and re-allowing the host doesn't recover them. Setting the list to `[]` does this everywhere.

**If work is still running, check these causes.**

*The release is old.* Before Claude Desktop 19.28495.1, a session already running on the host isn't stopped.

*The app can't be sure of the list.* It then ends nothing. This happens, for example, when you deleted the whole key, when the list comes from a per-user Windows policy or a configuration that the user applied locally, or when a Linux configuration file contains a key that the installed release doesn't know.

*Only a jump host was removed.* Dropping a bastion, the machine a connection passes through, ends no sessions.

*You edited a list that isn't in force.* Claude Desktop looks first at an administrator-delivered configuration: `HKLM` policy on Windows, a macOS configuration profile, `/etc/claude-desktop` on Linux, the Enterprise Admin Console, or a trusted bootstrap server (one whose `bootstrapUrl` came through device management or is covered by `trustBootstrapDelivery`). Claude Code's managed settings come second. Last is a configuration applied in the in-app configuration window, and `HKCU` policy belongs to that group. If none of them has a list, SSH remote sessions are off.

*The device was disconnected.* If it had no connection to the host when it applied the list, Claude Code on the host continues, as after any dropped connection.

**To be sure the work has ended,** stop its processes on the host itself.